A backend developer wants Claude Code to reach his team's issue tracker through an add-on, and he asks whether switching it on mid-session will make the next turn slow. The add-on is a plugin that provides an MCP server. Enabling or disabling such a plugin follows the same prompt cache rules as connecting or removing an MCP server. With tool search, the default on supported models, MCP tools are deferred: Claude Code keeps the tool list from the conversation's first request, so nothing already cached is disturbed. When tool search is off or unavailable, tool definitions load upfront in the system prompt layer, and adding a definition or removing one on purpose invalidates the cache. His colleague, who enables a code intelligence plugin instead, gets a different addition: Claude receives the LSP tool.